**Controlling restarts of a crashed language server in a Claude Code plugin**

When a language server from a Claude Code plugin crashes, Claude Code restarts it by default. An author who wants the server to stay stopped can turn that off with a boolean in the server's `lspServers` config. The same boolean covers the case where the server was stopped by a startup timeout, meaning it didn't answer the initialize request in time. To cap the attempts, give a count of zero or more in `maxRestarts`. The boolean switch is `restartOnCrash`:

```json
"restartOnCrash": false
```